**How to list admin decisions about one plugin version**

Two activity types in the Claude Compliance API record admin decisions on a plugin version: accepting its new sites, and allowing it despite a security scan verdict.

1. Request both types. Keep paging until `has_more` is `false`, because a page can hold fewer than `limit` activities while more remain.

```
GET /v1/compliance/activities?activity_types[]=claude_plugin_listed_web_request_sites_accepted&activity_types[]=claude_plugin_security_scan_override_updated
```

2. Group the results by `marketplace_id`, `plugin_id` and `plugin_version_id`, which both types carry.

3. Read the site acceptances. A `claude_plugin_listed_web_request_sites_accepted` activity means an admin accepted the version's new sites for the organization so that Claude can reach them. Take the number of sites opened from `opened_site_count`. The optional `previous_plugin_version_id` names the version whose sites had been accepted earlier, and it is unset when no such version existed.

4. Read the overrides. A `claude_plugin_security_scan_override_updated` activity adds two more identifiers: `plugin_version`, the version as the security scan reported it, and `scan_id`, the scan whose verdict the decision applies to.

5. Inspect the optional `scan` object, a snapshot of whichever scan was in effect for the version at that moment. Null has two possible causes: the version had no scan, or the scan's result could not be read. The snapshot has its own `scan_id`, which differs from the event's when a newer completed scan had replaced the allowed one or the allowed scan was no longer on record.

6. Note both verdicts in the snapshot. `assessment` comes from the Anthropic security scan itself, while `combined_assessment` is the overall verdict and is always at least as strict. The possible values are `fail`, `pass`, `unknown`, `unspecified` and `warn`, and the ranking from least to most strict is pass, warn, unknown, fail.